The team behind a crossword-publishing tool wants a tally of what its desktop agent does all day: how many clicks, how many keystrokes, how many screen captures. The first counting script searches each request's input for an operation label and finds nothing.

With Claude's computer use tool in its `computer_toolset_20260801` version, which Claude Opus 5.5 uses on the Claude API, the label is the block's `name`. The toolset has 17 member tools, one per action. Each call is a `tool_use` block marked `"toolset_name": "computer"`, and `input` holds that member's parameters alone. No `action` field exists in it.

```json
{
  "type": "tool_use",
  "id": "toolu_01Sb4g7TkY9wLu3pX6zM8eQc",
  "name": "key",
  "toolset_name": "computer",
  "input": { "text": "Tab", "repeat": 4 }
}
```

The script should count by `name` among blocks whose `toolset_name` is `computer`. Claude Opus 4.7, Opus 4.6, Sonnet 4.6 and Opus 4.5 support computer use only through the earlier `computer_20251124` version.